A birdwatching trip advisor assumes that every Claude reply has two parts, reasoning first and answer second. It crashes on some short questions and shows the wrong text on some long ones.

A Messages API response has no fixed layout of that kind. Its `content` can hold no thinking blocks, one, or several in a row, and each block holds either reasoning or one progress update. When Claude thinks, these blocks come first, ahead of `text` and `tool_use` blocks. With server tools, more thinking blocks can follow a tool result in the same response, so they aren't always confined to the start.

Choosing by type instead of position works for display, as in this Python:

```python
answer = [b for b in response.content if b.type == "text"]
```

The history sent back in `messages` should still be the full, unfiltered `content`.